Rendering at 720P or 1080P in the Zoom Video SDK for Web depends on a setting made when the client is initialized. According to the Zoom plugin for Claude, a partner-built plugin in Anthropic's `knowledge-work-plugins` repository, HD video needs WebRTC mode turned on at that point. The setting is the `webrtc: true` option in the object given to `client.init()`.

```javascript
await client.init('en-US', 'Global', { patchJsMedia: true, webrtc: true });

// Now you can use higher qualities
const element = await stream.attachVideo(userId, VideoQuality.Video_720P);
```